**Platform availability of raw-schema structured outputs**

Sending a raw JSON schema for structured outputs, so that Claude's response follows a schema supplied as plain JSON, has stable status on each of these platforms:

- Claude API
- Amazon Bedrock
- Amazon Bedrock (bedrock-runtime)
- Claude Platform on AWS
- Claude Models on Google Cloud (Anthropic managed)
- Claude Models on Google Cloud (Google managed)
- Microsoft Foundry